Drafting automations for abandoned carts and for winning customers back, and planning A/B tests measured on sales and profit, are tasks that a Shopify merchant can hand to a Claude marketplace plugin called Shopify Sales & CRO Skills - Automations.app. One caveat comes from the plugin's own listing: its results may suggest signing up free for Poptin's own service, or may mention the paid plans that Poptin offers.